In a tutoring app, a student asks for a full study guide, which takes three requests to finish, and then types a follow-up question. The developer wonders whether the history needs three assistant entries. It needs one. Resumable Messages (in beta on the Claude API) treat those requests as a single assistant turn. When the last response stops with a value such as `end_turn`, the turn is over. Its `content` goes into the same `assistant` message that collected the earlier complete blocks, and the next `user` message is sent with no resumption token.

In this Python SDK snippet, the last item of `messages` is that `assistant` message and `final` is the last response:

```python
messages[-1]["content"] = list(messages[-1]["content"]) + list(final.content)
messages.append({"role": "user", "content": "Quiz me on chapter two."})
# Send the next request with no resumption token
```